**Scripts, calls, and three kinds of failed call**

Scripts in a Claude Managed Agents session with async tools (beta) reach files, the network, and credentials only through calls. Three kinds of call fail:

- The agent calls one of its tools outside a script. The call doesn't run, has no event, and the agent gets an error.
- The agent or a script calls a tool that the session doesn't have, such as a removed one. The outcome is the same.
- A call goes to a tool of an MCP server that the API couldn't use. It fails but can have events.